**Claude Platform on AWS: regional scope and null dimensions**

Claude Platform on AWS limits each request to the beta Usage and Cost Analytics API to the workspaces in the AWS region of the endpoint being called. A report on the whole organization therefore takes one call per region. Some dimensions are also unavailable on this platform and are `null` on every row: `user_profile_id`, `claude_tag_category`, `claude_tag_user_id`, and the four Claude Managed Agents dimensions `agent_id`, `environment_id`, `deployment_id` and `session_id`.